**`anthropic.model_request` and `anthropic.session.outcome_evaluation` in Managed Agents**

These two OpenTelemetry span types are the ones to sum for the token total of a Claude Managed Agents session. `anthropic.model_request` is one model call inside an agent turn and carries the `gen_ai.usage.*` attributes. `anthropic.session.outcome_evaluation` spans matter if the session uses outcomes. Turn spans, named `anthropic.session.turn`, hold no usage attributes. The Claude API delivers these spans to a Console telemetry destination, a registered OTLP endpoint. The feature is in beta and available on the Claude API only.